Panther chose to implement Claude in Amazon Bedrock for reasons of security and privacy. "The biggest thing is privacy and the single tenancy nature of Panther," founder Jack Naglieri said in Anthropic's case study of the cloud security monitoring company. According to the case study, each customer's security data stays within that customer's own AWS environment. It never traverses the public internet and is never exposed to shared infrastructure.